Preparation for a certificate authority (CA) replacement on a Claude Enterprise MCP tunnel covers four items, whichever procedure applies. You need a terminal that has OpenSSL 3 and access to each install. For `helm upgrade`, you need the chart version and digest, taken from your records or recovered. An Owner, meaning an Owner or Primary Owner, has to be available to open the tunnel's page under **Organization settings > Tunnels** in claude.ai. Finally, the tunnel needs a free slot under its limit of two CAs.